Lena, a startup CEO, rarely reads a research report from start to finish. She jumps to the one finding that concerns today's meeting and often discovers it refers back to points made pages earlier.

The output format of the synthesize-research skill in Anthropic's product-management plugin addresses this kind of reading. It calls for clear headers and structured formatting, and it says each finding should stand on its own: "a reader should be able to read any single finding and understand it without reading the rest."

Her product manager can run the skill, which turns interviews, surveys and feedback into structured insights, with a research topic or question as its argument:

```
/synthesize-research $ARGUMENTS
```

Under that format, Lena should be able to find her finding by its header and understand it without reading the others.